**What's the switch for server-side summarizing on request?**

*I assumed it was a flag inside `context_management`.*

It is a separate field. On the Claude API, on-demand compaction, in which the server writes a summary of earlier messages when you ask, is enabled by adding this to the request body:

```json
"compaction": {"type": "summarize"}
```

The feature is in beta, so the request also needs the beta header `compact-2026-09-04`. That header has two jobs: it goes on the compaction request itself, and on every later request whose `messages` carry the returned `compaction` block. Since the block stays first in the history from then on, the header stays too. Do not send `compaction` and `context_management` in the same request.